**Q: What does `ccr_cross_session_message_accepted` mean, and can I read the message from it?**

This activity in the Compliance API feed (`GET /v1/compliance/activities`) records a message passing between two Claude Code sessions that belong to the same user. The sender is one of the user's cloud sessions, and the receiver is another of that user's sessions that requires a trusted device.

A cloud session has no device, so the server checked something else: that the sending session requires a trusted device too. The event tells you the message was accepted after that check.

You cannot read the message from it, because the message text is not recorded.